Every night, an online furniture shop regenerates descriptions for tens of thousands of products. The developer copied the live chat's code, so a script opens one streamed Claude request after another and prints words to a console that nobody watches.

Batch processing on Claude Platform suits this job. It processes large volumes of requests asynchronously, meaning that the work runs without the caller receiving a real-time response. It fits cases where real-time responses aren't needed, and a nightly catalog refresh is one of them.

Streaming on the Messages API serves a different need: setting `"stream": true` delivers a response incrementally, which helps when a shopper is waiting in the chat window. The shop can keep streaming for that chat and move the overnight descriptions to batch processing.